Mateo is extending Claude Code with event handlers written in TypeScript, and his editor offers no suggestions. He keeps a handwritten list of method names beside the keyboard and isn't sure that it matches the release he has installed.

What he is building is a mod, a Claude Code plugin whose hooks (event handlers) run when events happen; mods need v2.1.287 or later. Claude Code can replace his list. When it loads a mod from `--plugin-dir` in an interactive session, or loads a mod that Claude wrote for the user, it writes TypeScript declaration files into the mod's `.claude-plugin/types/` directory.

```bash
claude --plugin-dir ./first-mod
```

After that interactive session loads the mod, the declarations describe the exact events, mods API methods and elements of the Claude Code version that Mateo is running. His editor can use them to autocomplete and type-check the hooks.